**Questions about time buckets when you group by project**

These answers cover the Usage and Cost Analytics API on Claude Platform. Reporting by project and project tag is in beta (beta header `analytics-usage-cost-2026-08-24`), and it works on both the usage endpoint and the cost endpoint. The `time_bucket_width` parameter takes `1d`, `1h` or `1m`.

*Can I see minute-by-minute usage for each project?*
Yes, for up to 6 hours per request, with at most one project tag in `group_by[]` and no other dimension. At `1h`, the range grows to 3 days, still with one tag. At `1d`, or with the width not set, you get 31 days and up to 5 tags.

*What counts as "another dimension"?*
Every dimension except four kinds: `claude_project_id`, project tags, `cost_type` and `token_type`. `model` is a typical example of one that counts.

*Can I get hourly rows by project and `model` together?*
No. Once another dimension joins the project or tag grouping, `1h` and `1m` are not supported. You can use `1d` or leave the width unset, for a range of at most 3 days and up to 5 tags.

*I only filter by a project. Do these caps affect me?*
They don't. They apply to requests that group by project, by project tag or by both.

*When must I send `ending_at`?*
Send it whenever a request with this grouping sets `time_bucket_width` or has another dimension.

*Can I add RBAC groups?*
Not in the same request. A request grouped by project or project tag can't group by `rbac_group_id` or filter with `rbac_group_ids`.

*What happens if I go over?*
The API responds with a `400` error for any broken limit.